How much debt a target carries matters differently to different buyers: in the example given by S&P Global's tear-sheet skill, leverage that an investment-grade acquirer could manage would compound in a leveraged buyout (LBO). The skill, from anthropics/financial-services, asks for a single sentence of this kind under four figures: Total Debt, Cash & Equivalents, Net Debt and Net Debt / EBITDA. They come from balance sheet data fetched earlier and form the Capital Structure sub-table, placed under the Financial Summary of the Corporate Development tear sheet.